A proxy's idle timeout is how long it lets a connection sit without traffic before closing it. On a proxy that handles `POST /v1/files` for a self-hosted Claude Managed Agents server, this timeout must be longer than 10 minutes. That request uploads files through the Files API, which self-hosted servers offer in preview. The idle timeout is a separate setting from the total request duration, where the proxy must allow 50 minutes. Operators also allow 500 MB bodies and turn off buffering on the same route.